Choosing between an ANDA (Abbreviated New Drug Application, the route for generics) and a 505(b)(2) application is a pathway question on which the FDA has issued guidance, and Claude is given a link to it for pathway selection. Those two routes are half of the four application pathways covered, the others being the New Drug Application (NDA) and the Biologics License Application (BLA). A further group collects resources on the Investigational New Drug (IND) process. This arrangement is the drug/biologics resource table of the clinical-trial-protocol skill in anthropics/healthcare.